**What the tool field `eager_input_streaming` removes and what it keeps**

The tool field `eager_input_streaming`, set to `true` on a user-defined tool in a streaming Claude Messages API request, turns on fine-grained tool streaming. It removes the server's buffering and JSON validation of the tool's input. It keeps the accumulation contract, the client's procedure of starting an empty string, appending each `partial_json` fragment and parsing when the block stops. That contract is identical for standard tool-use streaming. The difference lies in the result: the concatenated string might not be valid JSON, so the client has to guard its parse.